**What `managed-mcp.json` blocks**

`managed-mcp.json` is the file with which a Claude Code administrator takes exclusive control of MCP servers. After it is deployed, from their next launch users can't use the servers in `.mcp.json` files, `~/.claude.json` files or plugins. They also can't add servers with the `--mcp-config` CLI flag. The claude.ai connectors that Claude Code fetches itself are suppressed too, unless the administrator allows them alongside the managed set.